Nadia is writing the server for a virtual real-estate tour service. It must set up a video room for each tour, look it up later, change its state, act on it during the tour and finally remove it.

In the Zoom Video SDK API that room is a session, and the Zoom plugin's Video SDK API reference lists these calls for it:

```
GET    /videosdk/sessions
POST   /videosdk/sessions
GET    /videosdk/sessions/{sessionId}
DELETE /videosdk/sessions/{sessionId}
PUT    /videosdk/sessions/{sessionId}/status
PATCH  /videosdk/sessions/{sessionId}/events
```

On the collection path, GET lists sessions and POST creates one. With a `sessionId`, GET returns the session's details and DELETE deletes it. The last two calls use different methods: updating session status is a PUT (operation `sessionStatus`), while in-session event controls use PATCH (operation `inSessionEventsControl`). Nadia should keep those two verbs straight when she writes her client.